**From ~330K tokens to ~210K, then a summary: a demo sequence**

Context at roughly 330K tokens fell to roughly 210K when tool-result clearing, set to keep 6 tool uses, dropped the earliest file reads; compaction then summarized what clearing had left. Neither had fired earlier, because both triggers sat above the roughly 167K tokens of the first reading batch. Memory was active throughout. This sequence came from the combined Claude API run in the Claude Cookbook's context-engineering notebook of March 20, 2026. Its values were chosen purely for demonstration, and production settings depend on an agent's own context-growth pattern.